**Keeping a session resumable after the container goes away**

Restarting a container, scaling it down, or moving it to another node wipes the local disk where a self-hosted agent keeps its transcript by default. A user who returns expecting to continue needs that transcript to exist somewhere durable. The Claude Agent SDK solves this with a `SessionStore` adapter, which copies the transcript to external storage. Example adapters cover database, key-value store, and object store backends, and custom adapters can be checked with a conformance suite. The Python SDK accepts the adapter through `session_store`:

```python
from claude_agent_sdk import query, ClaudeAgentOptions, SessionStore
import asyncio

user_input: str = ...
session_id: str = ...
session_store: SessionStore = ...


async def main():
    async for message in query(
        prompt=user_input,
        options=ClaudeAgentOptions(
            resume=session_id,
            session_store=session_store,
        ),
    ):
        ...


asyncio.run(main())
```